`session.status_idled` is a Claude Managed Agents webhook type, delivered in the payload's `data.type` field. It fires when the agent is awaiting input, which can be a tool approval, a custom tool result, or the next message. It also fires when the session pauses at its session budget. With async tools, it might not fire for a call that waits on you. In the Python SDK, where `event` is the result of `client.beta.webhooks.unwrap()`, a handler branch looks like this:

```python
data = event.data
match data.type:
    case "session.status_idled":
        session = client.beta.sessions.retrieve(data.session_id)
```